Schema compilation errors for Claude JSON outputs, the 429 and 529 responses returned before Claude runs, are more likely for certain requests, even when only one schema is in use. These are requests on Amazon Bedrock or Claude Models on Google Cloud (Google managed), requests from an organization that has HIPAA readiness enabled, and requests in a workspace with a customer-managed encryption key. Send them more slowly.